Can an application on `claude-haiku-4-5-20251001` or `claude-opus-4-5-20251101` reach a private Model Context Protocol (MCP) server through a tunnel? Yes, and so can one on `claude-opus-4-6`, `claude-sonnet-4-6`, `claude-opus-4-7` or `claude-opus-4-8`. The remaining supported IDs are `claude-haiku-5-5`, `claude-sonnet-5`, `claude-sonnet-5-5`, `claude-sonnet-5-6`, `claude-opus-5`, `claude-opus-5-5`, `claude-opus-5-6`, `claude-mythos-preview`, `claude-mythos-5`, `claude-fable-5`, `claude-mythos-5-1`, `claude-fable-5-1`, `claude-mythos-5-2` and `claude-fable-5-2`. These twenty make up the supported model list for MCP tunnels on Claude Platform, which is in research preview on the Claude API.